**Lecture notes: why a Claude token count belongs to one model**

A tokenizer turns text into the tokens that a model processes, and Claude models do not all share one. Claude 4.7 and later models, along with Claude Mythos Preview, run on a newer tokenizer. Feed them the same text an earlier model saw and the token total is roughly 30 percent higher, though the precise rise varies with the content and the shape of the workload.

This is why the token counting call takes a `model` argument. In the Python SDK:

```python
import anthropic

response = anthropic.Anthropic().messages.count_tokens(
    model="claude-opus-5-6",
    system="You are a scientist",
    messages=[{"role": "user", "content": "Hello, Claude"}],
)
print(response.json())
```

The output, `{ "input_tokens": 14 }`, describes this system prompt and greeting on `claude-opus-5-6`. The inputs mirror a message-creation request, and only the count comes back.

Each use of token counting is affected. A developer budgeting against rate limits and costs, routing requests among models, or fitting a prompt to a target length relies on a size known before sending. A size measured on `claude-opus-4-6` and reused for `claude-opus-4-7` would understate the request. The rule is to recount against the model you intend to call.

On the Claude API, every active model can be named in a count. The Opus choices are `claude-opus-5-6`, `claude-opus-5-5`, `claude-opus-5`, `claude-opus-4-8`, `claude-opus-4-7`, `claude-opus-4-6` and `claude-opus-4-5-20251101`. For Sonnet, the supported IDs are `claude-sonnet-5-6`, `claude-sonnet-5-5`, `claude-sonnet-5` and `claude-sonnet-4-6`. Both families span the 4.7 boundary, so a switch within Opus or within Sonnet can still call for a recount.